**Matter workspaces in the litigation-legal plugin**

A lawyer in private practice, whether solo or at a small or large firm, carries many matters for many clients at once. The Litigation Counsel plugin (`litigation-legal`) in Anthropic's GitHub repository anthropics/claude-for-legal addresses this with a skill named `matter-workspace`. The skill manages matter workspaces for multi-client practices, and it can create one, list them, switch the active matter, close a matter, or detach from the active matter.

A matter workspace holds the context of one client or engagement apart from every other. The skill states the rule as "Context from one must not leak into another" and calls itself "the thin file-management layer that makes that true."

Two lines in the practice-level CLAUDE.md, the plugin's practice profile, govern how the separation works. The first is `Active matter:`, found under the heading `## Matter workspaces`. It is the single source of truth for which matter is active. Switching matters edits that line, and no separate state file exists. The second is the `Cross-matter context` setting. According to the skill, it never reads across matters unless that setting is `on`.

The feature is off by default. In-house users run at practice level only, working from the practice profile without an active matter. Workspaces turn on in one of two ways: at cold-start (the plugin's setup interview) for users in private practice, or when someone edits the `## Matter workspaces` section of the practice-level CLAUDE.md.